`requests`, `cache_write_tokens`, and `miss_recache_tokens` are session counters in the `prompt_cache` object of Claude Code's status line JSON (v2.1.251 or later). `requests` is the number of API requests recorded for the main conversation this session. `cache_write_tokens` covers all tokens written to the cache this session. `miss_recache_tokens` covers the tokens written to the cache by requests counted as misses, meaning requests that re-processed content the cache already held.